Arjun supports the observability stack for a music-streaming team. Anthropic's trace deliveries to his collector are failing, and he hopes that Terraform will show what his server replied or which certificate step went wrong.

It won't show that much. The Anthropic Terraform provider's `anthropic_telemetry_destinations` data source reports the most recent failed delivery in `last_error`, under `items.delivery_health.traces`. The message is short, such as `TLS failure` or `HTTP error (status 503)`. It never contains the endpoint's response body, a header value, a network address, or TLS details.

For the likely cause of each error, Arjun reads Anthropic's OpenTelemetry export guide. For what his server actually replied, he takes `last_error_at`, the time of the failure that `last_error` describes, and looks at his collector's own logs around that moment.